Whether a codebase is written in Rust, PHP, Ruby, Java, C#, Go, TypeScript or Python, an SDK client is available for calling Claude with SigV4 authentication, AWS IAM access control and AWS Marketplace billing. Someone working from a terminal can skip client construction altogether and use the `ant` CLI, where every command other than `ant beta:worker` is covered after the AWS region and workspace ID are set in the environment. All of these reach Claude Platform on AWS, the service that Anthropic operates.